The team behind a furniture retailer's assembly-help assistant keeps a shared text file of old instructions. They paste the current wording into it ahead of each rewrite, afraid that saving will overwrite what was there.

On Claude Managed Agents, saving does not overwrite. An agent is the stored object that holds the model, the system prompt and the tools, and each version of it is immutable. An update that changes the agent, such as a new system prompt, creates a new version and leaves the existing version unedited. In the Java SDK (beta namespace), with `agent` as the object returned when the agent was created:

```java
var revised = client.beta().agents().update(agent.id(), AgentUpdateParams.builder()
    .version(agent.version())
    .system("You explain furniture assembly one step at a time.")
    .build());
System.out.println(agent.version() + " -> " + revised.version());
```

The printed line shows the version that the update started from and the new one. The versions can be listed with `client.beta().agents().versions().list(agent.id())`.